**Two Bedrock clients: which do I import?**

*I thought the Anthropic Python SDK had a single class for Amazon Bedrock, `AnthropicBedrock`. My editor also suggests one with "Mantle" in the name. What decides the choice?*

The Bedrock endpoint you call decides it. `AnthropicBedrockMantle` goes with the `bedrock-mantle` endpoint. `AnthropicBedrock` is for the `InvokeModel` API on the `bedrock-runtime` endpoint. Installation is identical, because both classes rely on the same extra:

```bash
pip install "anthropic[bedrock]"
```

Import the one that matches your endpoint:

```python
# bedrock-mantle endpoint
from anthropic import AnthropicBedrockMantle

# InvokeModel API on the bedrock-runtime endpoint
from anthropic import AnthropicBedrock
```

Code that calls `InvokeModel` on `bedrock-runtime` uses `AnthropicBedrock`, and code that targets `bedrock-mantle` uses the Mantle class.